Couples using a wedding-catering planner complain that the chat box greys out whenever a supplier order awaits sign-off. The developer had disabled it because, without async tools, a Claude Managed Agents agent does nothing else until its tool calls have results.

A session created with `async_tools={"type": "enabled"}` accepts a `user.message` while it's at `requires_action`, and a `system.message` can follow in the same request. In the Python SDK:

```python
message = {"type": "user.message", "content": [{"type": "text", "text": "Add a vegan starter."}]}
client.beta.sessions.events.send(session.id, events=[message])
```

The chat box shouldn't promise an instant reply. The agent might answer before or after the open calls end. Its reply might wait until a script (which the agent starts and which makes tool calls) gives output, or never arrive as an `agent.message`. Except after some stops, the message neither answers nor cancels the waiting order, so that call still needs its own answer.